**How to Catch Up on iMessages with Claude on a Mac**

This guide describes using Read and Send iMessages, an extension in the Claude marketplace on claude.com, to get a summary of recent messages.

1. Find the Read and Send iMessages listing in the Claude marketplace and choose "Add to Claude." The extension gives Claude the ability to send, read and manage messages in the macOS iMessage app.

2. Respond to the macOS security prompts. The extension interacts with the Messages app through macOS automation features, and it needs your explicit permission before it accesses Messages or Contacts. If you do not approve the prompts, it cannot get to those apps.

3. Ask Claude for what you want. A request such as "Summarize my recent messages and tell me which ones are most important" matches a use the listing describes: summarizing recent messages and helping you see what is most important.

The extension provides four tools: `read_imessages`, `get_unread_imessages`, `search_contacts` and `send_imessage`.

The extension is not an Apple product in the sense of affiliation or endorsement: Read and Send iMessages is neither affiliated with nor endorsed by Apple Inc.